"AI is not the pedagogy—you are" is a key takeaway from Claude Academy's AI Fluency for K-12 Educators course. The phrase places the teaching approach with the educator and not with the AI tool. According to the course, an educator's own values are what keep them in the driver's seat when they bring AI into their work.